One workspace at a semiconductor design firm carries two kinds of Claude traffic: a code-review bot and a throwaway prompt sandbox. The lead developer wants added safeguards on the bot alone and is looking for a way to mark individual requests or pick a single model.

Enterprise Frontier Safeguards (EFS), in beta, is scoped by workspace on Claude Platform. Once it is turned on for a workspace, it applies to every request to every model there, so the sandbox would be covered along with the bot.

Separate workspaces produce the split he wants. The code-review bot goes in a workspace where an Organization Admin turns on EFS in the Claude Console, and the sandbox runs in a workspace where EFS stays off. The bot's workspace can't be the Default Workspace, because the Default Workspace can't use EFS.